"Preconditions checked inside the tool" is a field of `skill/templates/tool_spec.md`, the tool spec template in Anthropic's single-agent-loop-kit. It takes the form of a two-column table that pairs each check with the message returned when that check fails:

```markdown
| Check | Message returned |
| --- | --- |
| | |
```

The template says who the failure text is for: "Write the message so the agent can act on it or explain it to the user".